**List Bundles in an organization-wide access audit**

List Bundles is the starting call for auditing Bundle access with the Claude Tag API (beta, Claude Enterprise only). A Bundle is a named set of access, and its targets are its attachments to Slack channels and workspaces. After listing Bundles, list each one's targets. Match a target's `slch_` ID to a channel, or match its `slws_` ID to a workspace and to that workspace's channels.